**Q: I'm new to the Claude for Manufacturing plugin and haven't opened the quality dashboard yet. What's on the page, top to bottom?**

The Quality Register, the plugin's dashboard of NCRs (nonconformance write-ups), starts with a banner saying that it is not your full quality library. Four parts follow in a fixed order:

1. Header counts for open, overdue and awaiting approval. Each count is printed from the stored records and has example rows below it.
2. The open items table.
3. Recurrence flags and supplier-caused flags.
4. Closed items, each with its close date, inside a collapsed `<details>` section.

Because the last part is collapsed, you expand it when you want to see what has been closed and when.